Days already paid for on a monthly Claude Pro subscription are not forfeited by moving to annual billing. Suppose a subscriber switches in the middle of a monthly period. The remaining part of that period still counts, because its value goes toward the invoice for the new annual plan. It arrives as an automatic credit for unused time on the first annual invoice.